Step 8 of the `supplier-quote-request` skill in Claude for Manufacturing builds the candidate list, meaning the suppliers who might be asked to bid. It draws on three places. The first is the `### Approved suppliers` table in `## Plant context`, captured at `onboarding` with the columns Commodity | Approved | Notes. The second is the ERP's vendor records (NetSuite, Infor M3, or the vendor export), used for names, contacts and any vendor whose category fits the commodity. The third is the incumbent, the supplier on the current purchase orders, included for comparison.